**Core keybinding contexts in Claude Code**

A context is the value in a Claude Code keybinding block that says where the block's shortcuts apply.

- `Global`: everywhere in the app.
- `Chat`: the main chat input area.
- `Autocomplete`: the autocomplete menu is open.
- `Confirmation`: permission and confirmation dialogs.
- `PermissionPrompt`: a permission prompt you can report as unwanted, or a `Blocked by auto mode` prompt.
- `Task`: a task is running in the foreground.
- `Transcript`: the transcript viewer.
- `HistorySearch`: history search mode (Ctrl+R).

Every block in the `bindings` array of `~/.claude/keybindings.json` names one of these or another context.